# Retrospective: the recipe link that our agent didn't open

**Background.** Our meal-planning agent runs on Claude Managed Agents (beta, header `managed-agents-2026-04-01`) in sessions with async tools. One of its custom tools searches our recipe index and returns a title and a URL. We expected the agent to pass that URL to web fetch and read the full recipe.

**What we saw.** In a test session, the URL was in the custom tool's result, yet the agent couldn't fetch the page.

**First wrong guess.** Someone suggested that web fetch and async tools can't be combined. They can: web fetch is supported in these sessions. The caveat concerns where a URL comes from. Web fetch has a notion of a URL that appeared in the session, and a URL delivered inside a custom tool's result might not qualify. The rule says "might not", so a run in which such a URL does work is no guarantee for the next one.

**Second wrong guess.** The OpenTelemetry trace held two turn spans where we had counted one turn, and we suspected duplicate telemetry. That was also expected behavior. The turn had gone idle at `requires_action`, and a turn that does so has more than one turn span.

**Change made.** When the agent must fetch a link that the recipe tool returned, our application now takes two steps in order:

1. It checks that the URL is one we expect, which for us means a page on our own recipe site.
2. It sends the URL to the session in a `user.message` event.

A URL that fails the first step is never sent.